**The scoring mismatch in hybrid search**

Combining the raw numbers from two search methods looks like an easy way to merge their results, but it does not work when each number comes from a separate scoring system. This is the main challenge in the multi-index retrieval-augmented generation (RAG) pipeline that Claude Academy teaches for Claude with Google Cloud's Vertex AI. One index reports cosine similarity, which is the output of vector (semantic) search. The other reports relevance scores, which are the output of BM25 (lexical) search. The pipeline therefore merges by rank, using Reciprocal Rank Fusion.